PostgreSQL, at version 16 or later, is what lets a self-hosted Claude Managed Agents server keep its data through a restart. The server (`cma-server`) stores agents, sessions, and each session's history in this database. A server can also run with no database. In that case it holds the same data in memory, and restarting it erases everything it held.